**Why the same session looks different on two connections**

An infrastructure engineer experimented with a third-party proxy last month and has since gone back to connecting directly to Anthropic. He notices that an old Claude Code session shows `[Unsupported tool content removed]` now, though it never did while the proxy was in place.

Tool content that the Anthropic API doesn't accept gets into a session file when something else answered in the API's format. The typical cause is a third-party proxy, set through the `ANTHROPIC_BASE_URL` environment variable, that translates another provider's tool calls.

Whether Claude Code removes that content depends on the current connection. From v2.1.246, it removes the content only when the session connects directly to the Anthropic API. When the session runs through a proxy or on another provider, Claude Code loads the saved history as it is. The placeholder line itself needs no action from him.